**Do I have to host a machine for my agent?**

*New to this, sorry. Before Claude Managed Agents can run commands, do I need to provision a server of my own?*

Only if you want to. In Claude Managed Agents (beta), an environment defines the sandbox where the agent runs, and a cloud environment uses an Anthropic-managed sandbox. In Python:

```python
from anthropic import Anthropic

client = Anthropic()

environment = client.beta.environments.create(
    name="quickstart-env",
    config={
        "type": "cloud",
        "networking": {"type": "limited", "allow_package_managers": True},
    },
)

print(f"Environment ID: {environment.id}")
```

The result exposes `environment.id`, which a session uses to reference the environment. The alternative to the cloud type is a self-hosted sandbox, which runs tools on your own infrastructure.